**Finding out which tasks an MCP server agreed to report on**

After a Model Context Protocol (MCP) client asks for task status updates with `subscriptions/listen`, it needs to know which tasks the server accepted. The Tasks Extension (SEP-2663, created 2026-04-27) has the server send back the IDs it has agreed to cover with `notifications/tasks`, and there may be none. They arrive in an optional string array:

```typescript
params: {
  notifications: {
    taskIds?: string[];
    // Other existing fields...
  };
};
```

The message that delivers this list is the `notifications/subscriptions/acknowledged` notification.